Dozens of times a day, a support technician shows Claude error screenshots and log files. He saves every screenshot to disk, opens the "+" menu in the chat box and hunts for the file, and he'd like fewer clicks.

Claude offers two shortcuts besides that menu. Files can be dragged and dropped directly into the chat window, so a TXT log can go from his folder into the conversation in one movement. Images can also be copied and then pasted into Claude from the clipboard. For a screenshot, he copies the image and pastes it into the chat, with no need to save a file and browse for it. The "+" menu remains available whenever he prefers it.